Competitive Dynamics is the part of the asset-comps skill's drug competitive map, in Anthropic's anthropics/life-sciences repository, that gives a short paragraph to each of three topics. Temporal projection asks what the landscape will look like at the likely launch of the subject asset, the drug being assessed. Combination threats covers multi-target approaches that could change the competitive calculus. Emerging threats covers novel modalities or approaches. In the template it comes after Withdrawn/Failed and before Gaps.